Before continuing a cut-off analysis, a spreadsheet-modeling agent tidies up: it trims whitespace from Claude's finished blocks, drops a beta header that seems unused, and reuses the container ID from its first request.

Under Resumable Messages (beta, header `resumption-2026-10-08`), the tidying has to go. A resuming request to the Claude API must keep the complete blocks, the beta headers and the user profile the same. So must every field outside the short changeable list: `max_tokens`, `stream`, `server_timeout_minutes`, `service_tier`, `thread`, `thinking.block_binding`, the authorization tokens in `mcp_servers`, and `cache_control` (but not its top-level value on a thread continue request).

The `container` ID is an exception, and the resuming request carries the latest one. The only other exceptions are the changes documented for combining Resumable Messages with other features and with refusals and fallback.